Organization type decides who can list connectors (remote MCP servers added for members) programmatically. A Claude Platform organization, also called a Claude Console organization, has no access. An organization with HIPAA readiness enabled has none either. Access belongs to Claude Enterprise organizations alone, and the feature under these limits is the Claude Connectors API, a beta API whose endpoints include List Connectors at `GET /v1/organizations/connectors`.